**Q: We're swapping in a new CA on our Claude Enterprise MCP tunnel. I'd like the old one gone first so we start clean. How do we remove it?**

Reverse that order. A tunnel can hold more than one certificate authority (CA) at a time, and more than one connect token too, so the old and new credentials can overlap. Deploy the new CA first, and have the old one revoked afterward.

The revocation is done by an Owner, meaning someone with the Owner or Primary Owner role. In claude.ai, they go to **Organization settings > Tunnels** (https://claude.ai/admin-settings/tunnels), open the tunnel's page, and choose **Revoke** from the three-dot menu of the old CA. Connect tokens work the same way: each has **Revoke** in its own three-dot menu.